Reading her meeting prep, Priya notices that a household's allocation has moved away from its targets, and she wants to see options for bringing it back and how taxes would affect the trades. The doc, built by the `/pre-meeting` skill in Anthropic's Claude for Financial Advisors plugin, doesn't go that far. The skill keeps Portfolio Review a meeting summary and tells Claude not to deepen it inline.

Instead, Portfolio Review closes with one line offering to run a separate skill, `/portfolio-rebalance-review`, for the full picture. That offer covers a full drift analysis (drift being the difference between target and current weights), rebalancing options, tax-aware trades and a rationale memo. Priya can take the offer when she needs the detail, while the prep doc stays something to read in 10 minutes.